**Advice column: "My Claude Haiku 5.5 prototype came from the chat app"**

*A reader writes:* "I drafted prompts for a recipe-tagging feature by chatting on claude.ai. Now I'm building it on the Claude API with `claude-haiku-5-5`. What was the chat version told that I never typed? And my tags arrive more slowly than I'd like from the model rated fastest."

On the first point, you can look it up. Anthropic publishes the system prompt for Claude Haiku 5.5, and it is the one in use on claude.ai and in the Claude apps. Reading it shows the instructions that surrounded your experiments there. For writing your own prompts, the better starting place is the guide "Prompting Claude Haiku 5.5", which exists because this model has behavioral differences and prompting patterns of its own.

On speed, "Fastest" is a comparison with the rest of the current lineup. The time a particular request takes depends on prompt length, output length and thinking effort. That last item surprises people. Claude Haiku 5.5 uses adaptive thinking out of the box, meaning it judges for itself whether a request calls for thinking and how much to do. You influence the depth through the `effort` parameter, which is `medium` on the Claude API when you set nothing.

There are four ways to bring latency down: pick the model, pick the effort level, shape the prompt, and stream the output. You have already used the first. For a tagger, try the second and third next: revisit `effort`, trim the prompt, and ask for tags only. If the tags appear on a screen that someone is watching, stream them as well.